KoalaFix's `remember` and `verify` tools write and maintain what a team keeps in its shared memory. With `remember`, a team decision, rule or fact is recorded under a name, and earlier values stay in that entry's history. With `verify`, a user marks that a fact's source still holds, or records the new value. KoalaFix is a connector in the Claude marketplace for software teams that use more than one AI tool.